A team lead at a consulting firm notices that one of her analysts is no longer taking a course, and she asks the firm's admin when he dropped it. She would also like to know when two new hires began theirs. The courses are on Claude Academy, and the firm is an eligible Claude Enterprise organization.

The admin can look at the enrollment records that Anthropic's Admin API returns from the read-only endpoint `GET /v1/organizations/academy/enrollments`. Each record shows when it last changed, and Anthropic's Claude changelog says that this can tell an organization when someone started or withdrew from a course. The value marks the record's most recent change. The records cover current members and courses that count toward the organization, and they also include status and completion dates.